# How to Retrieve an Organization Webhook Endpoint with curl

This walkthrough uses the Claude API's beta Get Organization Webhook Endpoint operation, which looks up one webhook endpoint owned by your organization. It works only after Anthropic has turned organization webhook endpoints on for your organization, and it is unavailable where HIPAA readiness is enabled.

**1. Set the ID.** Put the endpoint's ID in `WEBHOOK_ENDPOINT_ID`. It fills the path parameter `webhook_endpoint_id`, a string limited to 2048 characters and the only path parameter the operation takes.

**2. Choose the headers.** `anthropic-version` is an optional string. `anthropic-beta`, an array of AnthropicBeta values, has to contain `webhooks-2026-10-07`.

**3. Send the request.**

```bash
curl https://api.anthropic.com/v1/organizations/webhooks/$WEBHOOK_ENDPOINT_ID \
    -H 'anthropic-version: 2026-10-21' \
    -H 'anthropic-beta: webhooks-2026-10-07' \
    -H "Authorization: Bearer $ANTHROPIC_API_KEY"
```

**4. Read the result.** The body is a `BetaOrganizationWebhookEndpoint` object. This example `200` response uses placeholder strings for several values:

```json
{
  "id": "id",
  "created_at": "2019-12-27T18:11:19.117Z",
  "description": "description",
  "disabled_reason": "disabled_reason",
  "enabled_events": [
    "external_key.failed"
  ],
  "name": "name",
  "state": "disabled",
  "updated_at": "2019-12-27T18:11:19.117Z",
  "url": "url"
}
```

In this sample, `enabled_events` is a list of event names with one entry, `"external_key.failed"`. The `state` field reads `"disabled"`. Both `created_at` and `updated_at` hold timestamps, here `"2019-12-27T18:11:19.117Z"`.